**Where `system.message` lands: the primary thread**

`system.message` is delivered to a session's primary thread and to no other thread. The event appends system-level context in Claude Managed Agents (beta). Its destination explains how it is validated: the API checks whether the agent's primary model supports mid-conversation system injection and skips the subagent models. When the primary model has no such support, the event is rejected with the `model_does_not_support_mid_conversation_system` validation error.